**Q: Claude Enterprise Analytics API: what data does it actually return?**

A: Its endpoints serve three kinds of data: engagement, adoption, and cost. The figures are organization-wide for Claude Enterprise organizations and span Claude products such as chat, projects, and Claude Code. Engagement and adoption include user activity, active-user summaries, and project, skill, and connector usage. Cost and usage reports make up the rest, with amounts returned as decimal strings in cents (`"41280.000000"` is $412.80 USD).

Calls need an Analytics API key, created by the primary owner in claude.ai. Two gaps to know about: Claude Code activity through Amazon Bedrock isn't returned, and with customer-managed encryption keys some Claude Code and Cowork numbers can be zero or lower than actual use.